**Does a Claude Code managed-settings.json file follow a user everywhere, or just on the laptop we deployed it to?**

Just that device. A Claude Code `managed-settings.json` file applies only to sessions that run on the device that has the file. That scope includes local Cowork tasks on that device. A session that runs somewhere else isn't covered by the file.

Enterprise organizations have other controls for sessions off the device. An `availableModels` list set in Organization settings > Claude Code > Managed settings also applies to Claude Code cloud sessions. For Cowork and the unified Claude experience, that list has no effect, and the available models are controlled in Organization settings > Models.